Existing model and effort entitlements on Haiku 5.5, Sonnet 5.5, and Opus 5.5 are overridden in the unified Claude experience once the model router is enabled, so the affected role or organization gains access to all three there. Entitlements for Claude Code and for other models stay in place. An Enterprise plan organization enables this beta by picking a scope, either "Default for whole organization" or "Default for specific roles" with its custom roles selected, and saving. Those choices belong to the setting named "Auto model for unified Chat and Cowork."